A cross-session message in Claude Code can be delivered, refused, or announced with a notice while left undelivered. Someone who wants to know that a message arrived, without having it delivered, would pick the notice behavior. The setting that selects among these outcomes is `crossSessionInbound`. User, project, local and managed settings all accept it, so both individuals and organizations can configure it.